# Decision Guide: How Long Should an Agent System Prompt Be?

Authors writing agents for Claude Code plugins can size a system prompt against three tiers described in `system-prompt-design.md`, a reference file of the agent-development skill in the plugin-dev plugin. Each tier pairs an approximate word count with the contents expected at that length.

**If the prompt needs only the essentials, write a minimum viable agent.** The floor is about 500 words. Such a prompt holds a role description, 3 core responsibilities, a 5-step process and an output format.

**If it also needs quality standards and edge cases, write a standard agent.** This tier runs about 1,000-2,000 words. It gives a detailed role and expertise, 5-8 responsibilities, 8-12 process steps, quality standards, an output format and 3-5 edge cases.

**If it needs a multi-phase process, several output formats or embedded examples, write a comprehensive agent.** At about 2,000-5,000 words, it contains a complete role with background, comprehensive responsibilities, a detailed multi-phase process, extensive quality standards, multiple output formats, many edge cases and examples placed within the system prompt itself.

**In every case, avoid going past 10,000 words.** The guide calls that too long and says it brings diminishing returns.

Whichever tier is chosen, the first draft is revised after the agent has been tested. The guide's revision loop has five steps:

1. Identify where the agent struggled.
2. Add missing guidance to the system prompt.
3. Clarify ambiguous instructions.
4. Add process steps for edge cases.
5. Re-test.

Two of these steps, the second and the fourth, add material, so the 10,000-word warning still applies to a prompt that has been through several rounds.